**Q: I'm new to this and mostly care about what's happening outside right now. Does the Vaisala Xweather plugin for Claude have anything for that beyond the basic weather, like warnings or smog?**

It does. Among the tools that Vaisala Xweather lists in the Claude marketplace, several deal with current conditions. `xweather_get_current_weather` is the general one. For warnings, the plugin has `xweather_get_current_active_weather_alerts`, and for air quality it has `xweather_get_current_airquality`, with "airquality" written as one word. A fourth tool, `xweather_get_current_weather_impacts`, is named for current weather impacts. These four are not the only names that begin with `xweather_get_current_`, since two tropical tools, `xweather_get_current_active_tropical_systems` and `xweather_get_current_tropical_storms_near_location`, share that opening.